A greenhouse manager is tired of driving in on weekends to check her seedlings. She wonders whether anyone has left an AI model in sole charge of a living plant for months, with no person stepping in to help.

One such project is the subject of a Code with Claude session titled "Claude and Sol the Trophy Tomato." According to the session's description, Claude kept a tomato plant alive for 100 days with zero human intervention. That claim matches both parts of her question, since it gives a duration (100 days) and an amount of human help (none). She should treat it as the description's own claim about one tomato plant, and the description does not name the Claude model version involved. The session's page is at https://claude.com/code-with-claude/session/sf-ext-claude-and-sol-the-trophy-tomato.